Aiko joins the IT team at a manufacturing company and inherits a help channel where Claude Tag has been answering requests for months. She would like to see what instructions it is following, and she suspects one of them still names a colleague who has since moved to another team.

Claude Tag keeps its instructions for a channel in channel memory. Anyone in the channel can read that memory, and anyone in the channel can correct it, so Aiko does not have to find the person who first set Claude up. She reads the channel memory, finds the instruction that names her former colleague, and corrects it. The same memory is where the owner can record who handles a recurring kind of request and how to treat duplicates.